Questions about raising money, whether to do it, when to do it and how, can arrive in brief form, such as "SAFE or priced round" or "how do I find angels". Others concern timing or amount, like "should I raise now or wait" and "how much should we raise at seed". The SuperMe plugin in the Claude marketplace assigns all of these, casual phrasing included, to its `fundraise` skill.